Someone who uploads a TRES Finance spreadsheet for review wants insights rather than a dump of the data, so the write-up should be short and should begin by naming the report and its period in one line. That reasoning and that opening rule come from Step 3, "Present findings", of `tres-report-analyzer`, the skill in the TRES Finance plugin for Claude Code that instructs Claude on summarizing TRES report XLSX files.